"Adaptive (always on)" is the thinking designation of three current Claude models: Claude Fable 5.2, Claude Opus 5.6 and Claude Sonnet 5.6. Adaptive thinking means that the model decides how much to think, steered by the effort parameter. Two other models have adaptive thinking without the always-on qualifier. Claude Haiku 5.5 is marked simply "Adaptive", and the legacy Claude Sonnet 4.6 is marked "Adaptive (extended deprecated)".